An engineering manager at a utility company has Claude sorting incoming emails into billing, outage and moving requests. Her weekly report shows only how often the label was right, and her director keeps asking whether the system is quick enough and affordable.

Two further measurements answer him. The evaluation answers in the Claude Cookbook guide "Retrieval augmented generation" (July 2, 2024) identify 95th percentile response time and cost per classification as key metrics for evaluating a Claude-based classifier. The first is the time within which 95 percent of responses arrive, so it reflects slower cases. The second is what one labeling decision costs. She can record the duration and cost of each email in her test set and report both figures next to accuracy.